Which settings concern memory sync when a Claude Managed Agents sandbox is hosted by the customer? There are two to know, one named for the interval and one named for deletions: `memory_sync_interval` and `memory_sync_deletions`. A third identifier, `ANTHROPIC_WORK_SECRET`, accompanies them. All three come under memory stores in self-hosted sandboxes, so that is the context in which a developer encounters them.